Getting an access overview and revoking an OAuth grant are covered by two tools, `agent_access.overview` and `agent_access.oauth_grant.revoke`. They belong to a Claude marketplace plugin that users connect through a single OAuth sign-in and that lets Claude make phone calls, transcribe audio and narrate text. The plugin that lists these `agent_access` tools is Speko.